# Choosing a key for reading Plugin shares

`GET /v1/organizations/plugins/{plugin_id}/shares` belongs to the Claude Plugins API, which is offered to Claude Enterprise organizations only, and not to Claude Platform (Claude Console) organizations or those with HIPAA readiness enabled. The right credential depends on which organization's member-owned Plugins need reading.

**To read the organization the key was created in,** any accepted credential serves:

- an Admin API key with `read:plugins`
- an Admin API key with `read:org_audit`
- a Compliance Access Key with `read:compliance_org_data`, a scope that is accepted only while the Compliance API is enabled

**To read a child organization of a parent,** choose a `read:org_audit` or `read:compliance_org_data` key that was created for all of the parent's linked organizations. Such a key sets the `organization_id` query parameter to the child's UUID or `org_`-prefixed ID. A value in some other format returns 400. An organization that is not a child of the key's parent returns 404, as does one where the Plugins API is unavailable.

**A `read:plugins` key cannot cross organizations.** Apart from the parent-wide keys just described, a key may pass only its own organization's ID in `organization_id`, and naming another organization returns 404.

**If the key has no organization of its own,** `organization_id` is mandatory on each call.

**The key also decides where requests are counted.** The rate limit of 300 requests per minute applies to the organization in which the key was created, or to the parent organization for a key without its own. Every Plugins API `GET` and validation request shares that limit.